A library's IT coordinator has changed the password on an older catalogue server that accepts only a username and password, and Claude Tag sessions need the new one. The stored login is a Claude Tag Bundle credential with `auth.type` of `"basic"`, which sends a username and password by HTTP Basic authentication. He updates it with the Claude API's beta endpoint `POST /v1/organizations/claude_tag/bundles/{bundle_id}/credentials/{credential_id}`:

```json
{
  "auth": {
    "type": "basic",
    "username": "catalogue-bot",
    "password": "<new password>"
  }
}
```

The `username` is 1 to 512 bytes. The `password` is up to 8,192 bytes and can be empty. Neither value is ever returned by the API, so he cannot read the old username back from a response. He needs it at hand, because a `basic` update replaces the whole `auth` object.